Priyanka builds an upload tool for a print studio whose customers send large, detailed scans of artwork. Her code checks the size of each file on disk, lets through anything under 10MB, and then forwards the picture to Claude for a description. She wonders whether that check measures the right thing.

It does not. The Claude API allows at most 10MB per image, and the size is measured after base64 encoding, which is the conversion of the file's bytes into a text string for the request. Her check should therefore look at the encoded result. In Python:

```python
import base64

with open("image.png", "rb") as f:
    image_bytes = base64.standard_b64encode(f.read()).decode("utf-8")

encoded_size = len(image_bytes)
```

She compares `encoded_size` with the 10MB limit and shrinks any scan that goes over. The limit applies to every image individually, alongside separate limits on height and width.